**Q: Say Launch Radar finds a launch that deserves a proper legal write-up instead of a line in the weekly memo. What happens then?**

The work is handed off. When a launch needs a full legal review memo rather than a radar entry, the orchestrator in Launch Radar, the Managed Agent template in anthropics/claude-for-legal, emits a `handoff_request` for the `launch-review` skill. That skill runs in a fresh session, and the orchestrator does not draft the memo inline. The script `scripts/orchestrate.py` routes the request. The weekly radar therefore stays a triage document, while the full review memo comes from the separate `launch-review` skill.